**Q: My agent on Claude Haiku 5.5 skips the system message I insert after tool output. Isn't the system role always obeyed?**

Not in that position on that model. Claude Haiku 5.5 and Claude Sonnet 5.5 are trained to resist prompt injection through tool results, meaning instructions smuggled in with the output of a tool. A mid-conversation system message (a `{"role": "system"}` entry inside the Messages API `messages` array) that lands right after a tool result might be treated by these two models as untrusted text, and they might ignore it. If the text you inserted came from your end user, move it out of the system role: add it as a `text` block following the final `tool_result` block, inside the same `user` message.